A prototype built in five hours with Claude is what marketing now brings when it has an idea, and HR showed its performance insights concept as a working heat map instead of writing requirements. Both address how an idea travels from the person who has it to the engineer who builds it. Andrew Baker, who calls context transfer half the problem of an organization, said AI-driven prototypes now take the lead over complex business requirements documents at Capitec, where he is Group CIO.